**Shrinking a survey chat breaks a map that is still stitching**

A drone-mapping assistant uses threshold compaction (beta header `compact-2026-01-12`, edit `compact_20260112`) on Claude's Messages API, which summarizes older context once input reaches a token trigger. After each summary, the app replaces its message list with the `compaction` block and the last three messages. One afternoon a slow image-stitching call loses its results.

That replacement needs two checks at every compaction. First, was an async tool call still running at the block, meaning its latest `tool_result` before the block has `status: "running"`? Second, does any of the last three messages contain a `tool_result` for a call made before those three?

A yes to either question means the calls depend on the original messages. Skip the replacement for this round: keep the existing list, append the response to it, and continue the request.